The saas-msa-review skill in Anthropic's claude-for-legal repository produces a memo in the vendor-agreement-review structure, which already carries the privilege header, and adds SaaS-specific content after the standard playbook checks. Its template contains a Bottom line (can sign, fight for X first, or walk), AI and machine learning rights, and six findings. Auto-renewal records renewal date, cancel-by date, renewal price mechanism, playbook fit and a renewal-tracker flag. The others are price escalation, data exit (the one the business owner should read), SLA (skipped if the service is not business-critical), subprocessors and service changes.